An IT administrator at a manufacturer added several services to a settings file last week and assumes that the legal team's Claude setup will now show them all as working. The litigation-legal plugin, from the GitHub repository anthropics/claude-for-legal, does not count it that way. Its setup skill, `/cold-start-interview`, draws a line between two states of a connector, the link between the plugin and an outside system. A connector listed in `.mcp.json` is only "available". A connector that is actually responding is "connected".

The skill's instruction to Claude is: "Check what's actually connected, not what's configured." Its stated reason is that the two states are different and that confusing them destroys trust. The administrator's entries in `.mcp.json` therefore make those services available, and each still has to respond before the interview treats it as connected.